A freelance developer deploys client sites many times a day and would rather type one letter than spell out "production". Some clients also have one-off environments with their own names, which must still work.

Argument transformation, shown in the advanced-workflows reference of the command-development skill (from the plugin-dev plugin in Anthropic's claude-plugins-official repository), expands shorthand inside a Claude Code slash command. With `argument-hint: [env-shorthand]`, the template runs the first argument through a `case` statement:

```markdown
case "$1" in
  d|dev) ENV="development";;
  s|stg) ENV="staging";;
  p|prod) ENV="production";;
  *) ENV="$1";;
esac

Deploying to: $ENV
```

Typing `d` or `dev` gives development, `s` or `stg` gives staging, and `p` or `prod` gives production. The final `*)` branch catches every other value and passes it through unchanged, so the freelancer's custom environment names arrive in `$ENV` exactly as typed.